Fixing an agent's eval or production failure requires explaining it first, and that depends on transcripts showing each tool call, its result and the agent's next decision. Anthropic describes keeping them in durable, searchable storage, tied to a test case or real-data ID and to the versions of everything involved. Domain experts need a place to read them too: they won't read raw JSON, and engineers can't tell whether, say, an invoice exception was resolved correctly. "Don't let infrastructure slow down your agent build" (December 14, 2026) assigns both jobs to the observability platform.